Inside a ski resort's network, the lift-ticket code sits on `git.example.com:8443`, a name that points to an internal address. The operator has already put that entry on the list of permitted Git hosts, yet the agent's clone never connects.

By default, a self-hosted Claude Managed Agents server connects only to a Git host's public addresses. Allowing a host in `git.allowed_hostnames` doesn't change that. A second setting, `git.private_hostnames`, lists which of those allowed hostnames resolve to a private address.

Two details catch people out. Entries in `git.private_hostnames` carry no port, so the resort writes `git.example.com` there while keeping `git.example.com:8443` in the allowed list. The setting is also file only, with no environment variable, so it goes in `compose.config.yaml` on Docker Compose or in the `server.config` value of the server Helm chart on Kubernetes. It has no default.